Can a tool-generated file disappear while its conversation survives? In Anthropic's Compliance API it can. Generated files are usually deleted together with their chat, but an individual file might also have been deleted by itself. The pattern to look for has three parts: the file's endpoint returns a 404 `not_found_error`, the chat is not deleted, and the file's ID is missing from the chat's messages. That combination suggests, without proving, a standalone deletion. The place to check on each message is the `generated_files` array.